**RFC 6749, section 4.4: Client Credentials Grant**

RFC 6749, section 4.4, defines the OAuth 2.0 Client Credentials Grant. It is the underlying specification for the OAuth Client Credentials extension of the Model Context Protocol (MCP), identified as `io.modelcontextprotocol/oauth-client-credentials`. The extension brings this grant to MCP, so a client can present application-level credentials directly to the authorization server and receive an access token with no browser redirect or user interaction. The RFC text is available at https://datatracker.ietf.org/doc/html/rfc6749#section-4.4.